Two seconds after starting his local agent server, the builder of a crossword-clue assistant checks its health and sees the word `degraded`. He is about to tear everything down and start over.

He should wait and ask again. A self-hosted Claude Managed Agents server on the Docker Compose stack reports readiness at this endpoint:

```bash
curl -s http://127.0.0.1:8400/cma-server/readyz
```

A ready server answers with `"status":"ready"`. Right after start, it can answer `"status":"degraded"` for a few seconds while its first checks run, which matches what he saw. Troubleshooting is called for in two cases: the answer stays `degraded`, or the server answers `"status":"not_ready"`.

He repeats the `curl` command a few seconds later. If the reply contains `"status":"ready"`, he can go on to create an agent and start a session.